**Q: I'm about to open Claude Code in a folder for the first time. Will any mods start running before I've said whether I trust the folder?**

Not in an interactive session. When you start Claude Code interactively in a directory that you haven't trusted yet, the trust prompt comes first, and no mod loads until you answer it. A mod is a plugin that runs code inside Claude Code with the permissions of the user who installed it. The trust prompt affects when mods load, but it doesn't sandbox them. After a mod loads, it runs as you, with your access to files, processes and the network.